**Q: My claude.ai export came as three zip files. I assume I feed them to the Claude Desktop on 3P import wizard one at a time?**

Select them together instead. When a claude.ai export comes as more than one `.zip` file, download every one, click **Choose file…** in step 1 of the import wizard in Claude Desktop on third-party (3P), and pick all of them in the same selection. For an export that is a single `.zip`, you select just that file. Then click **Continue**.

The file option is turned off if your administrator restricted imports to certain claude.ai organizations with `allowedOrganizationUuids`. In that case you can import only by signing in to a listed organization.